**Since switching to Claude Fable 5.2, our output reads kind of staccato. We do have a bunch of old style rules in the system prompt. Related?**

Quite possibly. Claude Fable 5.2 adheres closely to style rules for writing, so a rigid cap can show up directly in the prose. A rule like "one instruction per sentence, in 20 words or fewer" is the sort of hard limit that can make its writing choppy.

Go through the rules and take out any you no longer need. Order matters if you also plan to add Anthropic's suggested "Communicating clearly" system prompt text, which helps final reports make sense on their own: prune the old rules first, then add that text. Make system prompt changes in new conversations only.